Problem Awareness is one of the three components of Delegation, the first core competency in Claude Academy's AI Fluency Framework Foundations course. It means having a clear understanding of your goals and of the nature of the work needed to achieve them. The timing is part of the definition: this understanding comes before you involve AI. The other two components of Delegation are Platform Awareness and Task Delegation.